Lacuna Research, a connector on the Claude marketplace for searching machine learning and AI literature, draws its papers and preprints from arXiv, OpenReview and major ML venues. Its listing names five of those venues, NeurIPS, ICML, ICLR, CVPR and ACL, and follows them with "and more", so the five are examples and not the complete set.